"Promptable offering" is the term that the Enterprise Frontier Safeguards (EFS, in beta) application uses for one kind of product built on Claude. The test has two parts: people outside the company prompt the model, and they get open-ended responses. Having a Claude-based product with outside users does not stop a company from applying for EFS, although whether the product is promptable affects what the application covers.